**Bringing colleagues onto a Claude API team**

When a second or third person joins a project built on the Claude API, the organization may want that person added as a user on its team. No separate product is needed for this step. The organization does it in the same place where it created its account for API access and where it generates API keys: the Claude Console.